A junior developer named Tomás has inherited a booking app and needs to add recurring reservations. He wants to see what Claude intends to change before any source file is touched, so he has been starting each session with a long paragraph pleading, "just look around first, please don't edit."

Claude Code has plan mode for this. In plan mode, Claude is told to do its research without editing the source files. It reads the code, figures out what needs to change, and then hands over a plan for the user to review. Tomás can use plan mode before Claude writes a single line of the reservations feature, describe what he wants, and read the resulting plan. That puts the scoping of a long task ahead of the execution.